**How to look up one Claude Tag workspace by its Slack identifier**

These steps use `anthropic_beta_claude_tag_slack_workspaces`, a data source in the Anthropic Terraform provider (`anthropics/anthropic`, public beta). With none of its optional arguments set, it lists all Slack workspaces set up in Claude Tag; here the list is narrowed to one.

1. **Pick the right identifier.** A workspace object carries two. Its `id` begins with `slws_`. Its `slack.workspace_id` is Slack's identifier, which begins with `T`, as in `T0123ABCD`. The `slack_workspace_id` argument expects the Slack one, not the `id`.

2. **Choose which settings to read.** Leave `include_inherited` out, or set it to `false`, to see what the workspace itself stores. Set it to `true` to see what applies in the workspace once the organization's Slack defaults are taken into account; each member of `sources` then names the level that its value comes from.

3. **Write the block.**

```hcl
data "anthropic_beta_claude_tag_slack_workspaces" "team" {
  slack_workspace_id = "T0123ABCD"
  include_inherited  = true
}
```

4. **Allow for an empty result.** The read-only `items` list holds that workspace alone, or nothing when the workspace is not set up in Claude Tag. Check for an entry before reading attributes from it.

5. **Repeat the lookup after a removal.** The `slws_` identifier stays fixed only for as long as the workspace remains set up. If the workspace is removed and then set up again, it receives a new `id`, and the old one keeps returning 404. Running the lookup by Slack identifier is the way to obtain the new value.